**Q: Am I right that the brand icons in S&P Global's funding digest need no API key and no network lookup?**

That's right. According to the funding-digest skill in S&P Global's plugin (anthropics/financial-services repository), the `simple-icons` npm package bundles 3,300+ brand SVGs and works entirely offline, with no API keys and no network calls. It is the first tier of the skill's logo pipeline for the PowerPoint slide. Because the icons are SVG files and the skill saves logos as PNG, it installs `sharp` alongside the package to handle SVG-to-PNG conversion:

```bash
npm install simple-icons sharp
```